**Handover memo: the chart-description service on Claude Opus 4.8**

You are inheriting a service that sends sales charts and analyst notes to Claude Opus 4.8 and stores the written summaries it returns.

**What the service calls.** Production uses the Claude API with the model ID `claude-opus-4-8`. That identical string identifies the model on Microsoft Foundry, on Claude Platform on AWS, and on Claude Models on Google Cloud in its Google managed and Anthropic managed forms, so a move to any of those leaves the ID unchanged.

**What the model can take and give.** Claude Opus 4.8 accepts text and images and returns text. It can describe a chart, but images are not among its outputs. The context window is 1M tokens, and because we call the synchronous Messages API, each response is limited to 128K tokens.

**How it thinks.** Claude Opus 4.8 uses adaptive thinking, meaning the model decides how much to think under the guidance of the effort parameter. We never set effort, so the Claude API default of `high` applies.

**What it knows.** Both the reliable knowledge cutoff and the training data cutoff are January 2026. We include later market context in the analyst notes for that reason.

**How long it lasts.** The model came out on May 28, 2026 and is now marked "Active (legacy)". It remains available, with retirement not sooner than May 28, 2027. Anthropic recommends considering a migration to Claude Opus 5.6, the current Opus model, and evaluating that move is the first open item on your list.